A 25% premium over the base input token price for cache writes, and 10% of the base price for cache reads, were the rates Anthropic gave when it opened a beta for Claude 3.5 Sonnet, Claude 3 Opus and Claude 3 Haiku. No single cache read figure holds across all models, since that price varies by model. What a developer pays depends on how many input tokens are cached and how frequently they are reused. These terms describe prompt caching, Anthropic's feature for keeping context cached between API calls.